**Why a problem can show up with a later edit in VS Code**

When Claude makes a run of consecutive edits in VS Code, a new problem may be reported with an edit that comes further along in the run. This follows from a speed improvement in which the edits waiting in the queue use one common wait for new problems. The Claude Code VS Code extension received it in version 2.1.327 (November 17, 2026).